**Project tags in the Admin API and the Usage and Cost Analytics API**

Project tags classify a Claude Enterprise organization's usage and cost. As of December 10, 2026, the Admin API manages them in beta. From your own systems, you can list the organization's tag keys, add values to a tag key's list, and set the tags on claude.ai projects. On the reporting side, the Usage and Cost Analytics API can break down usage and cost by claude.ai project and by project tag. That breakdown is also in beta, and it is limited to Claude Enterprise organizations with access to project tags.